A database administrator wraps a risky script in a Claude Code slash command. When the script breaks, he wants whoever ran it to understand the failure and know where to turn.

The error recovery guidance pattern, from the documentation-patterns reference of the plugin-dev plugin's command-development skill in Anthropic's claude-plugins-official repository, gives a structure. The command runs the script with the bash execution syntax, an exclamation mark followed by the command in backticks, then checks for a non-zero exit code:

```markdown
!`risky-operation.sh`

if [ $? -ne 0 ]; then
  ❌ OPERATION FAILED
```

On failure the message is split into four sections: WHAT HAPPENED, WHAT THIS MEANS, RECOVERY STEPS and NEED HELP?. The first states that the script returned a non-zero exit code. The last points to a troubleshooting guide and gives an error code to quote to support:

```markdown
  NEED HELP?
  - Check troubleshooting guide: /help troubleshooting
  - Contact support with error code: ERR_OP_FAILED_001
```